Temperature, as a default setting for new prompts in the Claude Console, was raised from 0 to 1 on February 24, 2025. Anthropic made the change for consistency with the Claude API, whose default temperature was 1. The update reached new prompts only, and prompts that were already saved in the Console were left unchanged.